Two dashboards confuse the operations lead at a solar panel installer. Her company builds on the Claude API through the Claude Console, and its field crews also work with Claude in Slack. She asks a developer to script the Slack side and assumes it sits somewhere among the Console's workspaces.

It doesn't. The Slack side is Claude Tag, a claude.ai product that is unrelated to the Claude Console and to Claude Platform organizations, workspaces and API usage. Searching the Console for it leads nowhere.

The programmatic route is the Claude Tag API, which manages Claude Tag in Slack. The API is in beta and only Claude Enterprise organizations can use it, so the developer's first check is whether the installer has such an organization. Requests then need an Enterprise Admin API key created in claude.ai and the beta header `experimental-claude-tag-2026-10-21`.